The `anthropic-beta` request header is where raw HTTP clients of the Claude API put the value needed for session-scoped file listing. Session-scoped listing means filtering the Files API list by `scope_id` to get the files of a Claude Managed Agents (beta) session. The Files API otherwise needs no beta header, but this filtered listing must send:

```
anthropic-beta: managed-agents-2026-04-01
```